**Review comments: a Python approval handler that waits too long**

The pull request handles approvals for a Claude Managed Agents (beta) multiagent session. Subagent tool calls that pause for approval are cross-posted to the primary thread, so the handler reads the session stream. The submitted version:

```python
if event.evaluated_permission == "ask":
    pending.append({
        "type": "user.tool_confirmation",
        "tool_use_id": event.id,
        "session_thread_id": event.session_thread_id,
        "result": "allow",
    })
# pending is sent later, once a requires_action idle arrives
```

**1. Batching until idle.** This agent uses async tools, where each call is answered at its own event rather than from an idle. It also starts dynamic workflow runs, which process work with many pieces. Threads of a run cross-post their calls too, and those get answered on arrival, without waiting for a `requires_action` idle.

**2. Echoing the thread.** Remove `session_thread_id`. The server routes a `user.tool_confirmation` by `tool_use_id`, and a `user.custom_tool_result` by `custom_tool_use_id`.

**3. Hard-coded `"allow"`.** Write an `approve()` function that asks a person or applies the team's own rule, and have it deny when the session is unattended.

**4. No record of answered calls.** Keep a set of IDs already confirmed in this session and skip them.

Suggested replacement, run for each tool-use event in the stream loop:

```python
if event.evaluated_permission == "ask" and event.id not in confirmed:
    client.beta.sessions.events.send(session.id, events=[{
        "type": "user.tool_confirmation",
        "tool_use_id": event.id,
        "result": "allow" if approve(event) else "deny",
    }])
    confirmed.add(event.id)
```